**The ID on my pending tool event starts with `sevt_`. Do I need to look up a different one before approving it? (Claude Managed Agents, TypeScript)**

That's the right ID. In a `user.tool_confirmation` event, `tool_use_id` takes the `id` of the tool-use event you're answering, which typically has the form `sevt_...`. The field name suggests a `toolu_...` ID, but that is the wrong value here.

```ts
await client.beta.sessions.events.send(session.id, {
  events: [{
    type: 'user.tool_confirmation',
    tool_use_id: event.id, // sevt_...
    result: 'allow',
  }],
})
```

Here `event` is the `agent.tool_use`, `agent.mcp_tool_use` or `agent.custom_tool_use` event that arrived with `evaluated_permission === 'ask'`, the marker for a call awaiting your decision.